# Estimating the token bill for a cached research session on Claude Fable 5.1

Suppose an analyst's agent loads 400,000 tokens of reports into the prompt cache, then answers 50 questions against them on the Claude API. The figures below use the prices from September 1, 2026, the day Claude Fable 5.1 (`claude-fable-5-1`) launched as the successor to Claude Fable 5 for long-running agentic coding, knowledge work, and research.

**Fit.** The model launched with a 1M token context window by default, 128k max output tokens, and always-on adaptive thinking, so the reports fit in the window.

**Rates.** The launch price was $10 / $50 USD per million tokens (MTok) for input and output, equal to Claude Fable 5. A cache read cost $0.25 USD per MTok, or 0.025x the base input price, and cache write prices did not change. Claude Mythos 5.1 (`claude-mythos-5-1`, for Project Glasswing participants) launched with the same limits and rates.

**Arithmetic**, leaving out cache writes and the text of the questions:

| Item | Tokens | Cost |
|---|---|---|
| 50 cache reads of 400,000 tokens | 20M | $5.00 |
| The same tokens at the base input price | 20M | $200.00 |
| Output | 60,000 | $3.00 |

The price of a cache read differs by model, so the first row has to be recomputed for any other model.

**Keeping the cache valid.** Two betas from September 1, 2026 adjust a conversation without losing the cache:

- To change effort for later turns, add a `role: "system"` message carrying `output_config.effort` inside `messages`, and send the `mid-conversation-output-config-2026-07-01` header. This beta covered Claude Fable 5.1, Claude Mythos 5.1, and Claude Opus 5.
- For a one-turn reminder, set `clear_at: "next_user_message"` on a mid-conversation system message, with the `mid-conversation-system-clear-at-2026-08-21` header. After its turn, the message remains in the history at no token cost.